**Q: What does an open source review from the claude-for-legal IP plugin tell me, and who decides whether we can use the code commercially?**

The skill is `/ip-legal:oss-review`, part of the IP Counsel Plugin (`ip-legal`) in Anthropic's claude-for-legal repository. OSS means open source software. The skill checks the open source licenses in a repo against your OSS policy, and it flags license obligations and incompatibilities.

Approval of commercial use is outside its role. The plugin's README says the skill "does not bless a commercial-use decision" and assigns that call to engineering and legal, who decide it together. The review therefore tells those two teams what the licenses require and where they conflict, and the decision stays with them.